**Q: I've run migrations for years and always scheduled expert review at the end. Does that timing change when agents write the code?**

It reverses, according to Anthropic's guide "How to prepare for AI-driven code modernization projects" (September 2026). In the traditional, non-agentic pattern, review happens at the end. Many of the guide's review rules instead front-load subject matter expert (SME) hours by engaging those experts early in the project. Their feedback tunes both the agentic workflow and the certificate, meaning the conditions every change must meet, before the full modernization begins. Their sign-off on sample outputs serves a second purpose as well: it becomes further justification for a lighter review path where there is high confidence.